**Q: How does `/fact-check` judge whether a source is any good?**

In the research agent of Anthropic's claude-agent-sdk-demos repository, the last step of the `/fact-check` command is source quality evaluation, which has Claude rate sources on four criteria. Authority concerns the expertise of the source. Recency concerns how current it is. Objectivity concerns potential bias. Corroboration concerns whether multiple sources agree.

The command file, `research-agent/.claude/commands/fact-check.md`, lists them this way:

```
Rate sources on:
- Authority (expertise of source)
- Recency (how current)
- Objectivity (potential bias)
- Corroboration (multiple sources agree)
```

This evaluation follows claim decomposition, source search, verification assessment and context analysis in the command's five-step process.